**Two calls, A and B. My last `user` message only answers A, I threw away Claude's response, and now B has a result. Any merging needed?**

None. With async tools on the Messages API, leaving a response out of `messages` means your last `user` message is still the final entry, so new results go there. The one-result-per-call limit on a message isn't in play, because that message has nothing for B. Add B's `tool_result` to it, whether the result is running or final, and leave the other blocks as they are:

```json
{
  "role": "user",
  "content": [
    { "type": "tool_result", "tool_use_id": "toolu_01", "content": "Lint: no errors" },
    { "type": "tool_result", "tool_use_id": "toolu_02", "content": "Build 7: succeeded" }
  ]
}
```

Here `toolu_02` is B's newly added final result.